Why do copied sign-ins fail to show up when a parent organization key asks the Compliance API Activity Feed for one linked organization's activity? The copies recorded for that organization are served to a key restricted to it, and never to the parent's key. The parent's key has access to the original sign-in, sign-out, and setting-change activities, and reaching them means dropping the `organization_ids[]` filter from the request.